**Q: My `SubagentStop` hook can still block structured output and read it from `last_assistant_message` on Claude Code 2.1.354, yes? I built it against 2.1.353.**

No. Claude Code 2.1.353 let `SubagentStop` hooks block structured output or read it in `last_assistant_message`, but 2.1.354 reverted that change. A hook that depends on either ability needs to be reworked.

The Claude Code changelog names the replacement: use a `PreToolUse` hook on `StructuredOutput`. Move the logic that inspects or blocks structured output out of the `SubagentStop` hook and into that one.